**A marketplace entry that points at a missing folder**

A Claude Code marketplace, the catalog plugins are installed from, can list a plugin by a relative path like `./plugins/my-plugin`. When the plugin is enabled but that folder is absent from the marketplace, the maintainer has two options: bring the folder back or fix the `source` path in the entry. Everyone else passes the problem to the marketplace owner. In a session, the `/plugin` panel's **Errors** tab reports it as `Plugin directory not found at path: <path>`.